Compiling a doctoral thesis with all its figures takes six minutes, and an academic-writing agent on `claude-opus-4-8` starts the compile through the bash tool. The student can't get an answer about a citation until it ends.

Async tools on the Claude Messages API let Claude keep working during a slow call, but calls to Anthropic-schema client tools, such as the bash, text editor, memory, or computer use tool, can't be async. The agent needs a custom tool for the slow command:

```json
{
  "name": "compile_thesis",
  "description": "Compile the thesis to PDF. A run takes minutes.",
  "input_schema": { "type": "object", "properties": { "file": { "type": "string" } }, "required": ["file"] }
}
```

The application declares the wait tool (`{ "type": "wait_20261101", "name": "wait" }`) too, answers `compile_thesis` with a `tool_result` whose `status` is `"running"`, and sends the final result when the compile ends. Claude Opus 4.8 and newer models support this.